Sorting issues into categories and setting their priority is a task that Claude Code users can hand to a skill when working with Atlassian Cloud products. The skill ships in Atlassian MCP, a plugin listed in the Claude marketplace that connects to Jira, Confluence and Compass. For categorizing and prioritizing issues, its name is:

```
/triage-issue
```